The login code that Claude Code's browser sign-in gives you has a `#` in the middle and can expire, so copy all of it and paste it promptly. An expired code, or one cut short during copy-paste, produces `OAuth error: Invalid code. Please make sure the full code was copied`; pressing Enter retries, and you should finish soon after the browser opens. Recopying the entire code with its `#` and pasting once more is the fix when Claude Code says `That doesn't look like the full code`.